Daily aggregation is how the Claude Code Analytics API organizes its data. Each request covers exactly one day, the one named in the `starting_at` query parameter as a UTC date in YYYY-MM-DD format. Despite its name, `starting_at` doesn't open a date range.

```bash
curl "https://api.anthropic.com/v1/organizations/usage_report/claude_code?starting_at=2025-09-08" \
  -H "anthropic-version: 2026-10-21" \
  -H "x-api-key: $ANTHROPIC_ADMIN_KEY"
```

The response holds metrics for September 8, 2025 only.